**Where Finance Toolkit's data comes from: four providers compared**

The Claude marketplace listing for the Finance Toolkit plugin names four outside providers, and they play three different roles.

| Provider | Role in Finance Toolkit | Condition in the listing |
|---|---|---|
| Financial Modeling Prep | Access to 30+ years of financial data | An API key is required, obtainable at jeroenbouma.com/fmp |
| Yahoo Finance | Fallback for rate limits | Built in |
| OECD | Macro database | Accessed independently |
| GMDB | Macro database | Accessed independently |

Financial Modeling Prep is the only one of the four for which the listing names a key. A user who wants the 30+ years of history must hold that credential. Yahoo Finance appears in a narrower role: it is the fallback for rate limits, the caps that services put on request volume. OECD and GMDB supply macro databases, meaning data about whole economies.

The breadth that the listing claims helps to put these roles in context. On the macro side, Finance Toolkit counts 50+ macro and fixed income indicators. It also reports 20+ risk and performance metrics, 30+ technical indicators and 80+ fundamental ratios. Alongside those measures, the listing says that the plugin includes analyst estimates, historical prices and the financial statements themselves.